**Thinking blocks sent from an unlinked account**

Claude Haiku 5.5 thinking blocks (the reasoning blocks in Messages API responses) are discarded when they arrive from an account that didn't produce them and isn't linked to the one that did. The API removes the block before the model receives the request, and the request then succeeds without that reasoning. One affected design is a service that draws on a single conversation store for several customers and replays conversations through a different account.